Yusuf's genealogy app lets people close a chat and resume it days later. While inspecting a saved conversation, he spots unfamiliar metadata on the entries. He considers parsing it to build his own store of search results to resend on follow-up questions.

No such store is needed. Claude for Foundation Models, the beta Swift package that connects Claude to Apple's Foundation Models framework on the OS 27 betas, keeps everything the API needs back on later turns. That includes thinking signatures, search results, citations, and a search that was still running when one of the app's own tools was called. The package stores this on the transcript entries under a reserved metadata key, `claude.content`, and replays it automatically, including across a persisted `Transcript`.

Yusuf should treat that key's value as opaque. To display tool activity, he can read `session.transcript.claudeServerToolActivities`, which lists every server-side tool round-trip in the conversation.